An Anthropic SDK middleware chain sits between the SDK and the HTTP client. Take a chain of two middleware, A and B. Your code makes an API call to the SDK, the SDK passes the request to A, A forwards it to B, and B forwards it to the HTTP client. The response travels from the HTTP client to B, then to A, then to the SDK. After the last attempt, the SDK returns the result to your code.